The `slack_channel_enabled` error blocks the removal of a channel where Claude is turned on, whether by the channel's own setting or by an inherited one. The Claude Tag API (beta, Claude Enterprise organizations only) returns it with status `400`:

```text
id: Claude is on in this channel; set `enabled` to false on the channel and then remove it
```

Turn Claude off in the channel, then repeat the removal. Organizations under a restricted compliance configuration, such as zero data retention, are the exception and can remove a channel while Claude is on.